# Five places to teach Claude Tag something lasting

When Claude Tag (Claude in Slack) makes a mistake or learns something useful, the lesson can be stored in five places. They differ in who may write to them and how far they reach.

**Channel memory** holds how one channel should behave: format, tone and when to respond. Anyone in the channel creates it by stating the preference and asking Claude to remember it. It stays in that channel, and it reaches the whole workspace only if Claude saves it as a workspace note from a public channel.

**Channel instructions** are standing rules for one channel, and they outrank channel memory. The field is on the Configure page. Channel members can edit it unless an admin has restricted editing.

**`CLAUDE.md`**, a file at a repository's root, follows the repository instead of the channel. It records file layout, PR labels and dependencies to install. Anyone with write access to the repo can change it, and every session working in that repo benefits, whichever channel started it.

**A skill** in the organization's plugin marketplace teaches correct use of a tool, or a specific process, across the organization. It reaches each workspace and channel it's added to. An organization Owner adds it, though anyone can ask Claude to open a pull request proposing a change.

**Workspace instructions and Slack instructions** are standing rules for many channels, found in Claude Tag admin settings. Workspace instructions apply to every channel in one workspace, and Slack instructions apply to all of Slack. An organization Owner writes them, and a Claude Tag admin can do so for a workspace.

Ordinary members can write the first three themselves, given the permissions above.